**My agent was waiting on a custom tool when the Managed Agents session ran into its budget. If I send the tool output now, does that wake the agent up and get it spending again?**

Sending the output triggers no model request. Claude Managed Agents (beta) treats `user.custom_tool_result` and `user.tool_result` as settle events, which close out work that was already in progress, and a session at its spend cap still accepts them. The platform records your result, and the session stays paused at its budget, so the model doesn't get called to act on the output yet. To get the agent moving again, update the session with a changed budget or remove the budget. An accepted update resumes the work that the budget paused.